**Q: Two lawyers in our pilot have started building their own Claude skills without being asked. I read that as a good sign. Is it?**

It is. The adoption roadmap in Anthropic's guide "Claude for the legal industry" calls champions starting to build their own skills a strong signal that a pilot is working. A skill here is a team's workflow encoded for reuse with Claude. The roadmap illustrates the point with a privacy counsel who has been running a DPIA (data protection impact assessment) workflow by hand. She turns it into a skill with the firm's template and approval flow embedded, and the rest of the legal team can begin using that skill immediately.